A student's project reaches the point where a tester approves access on Zoom's page and lands back on the project's site with extra values in the address bar. He does not know what to do with them.

In Zoom User OAuth 2.0, that redirect carries `code` and `state` query parameters, as in `https://yourapp.com/callback?code=AUTH_CODE&state=STATE`. The app must trade the code for an access token before calling the API. The Zoom plugin's Authentication Guide, in Anthropic's `knowledge-work-plugins` repository, shows the exchange as a form-urlencoded POST with Basic auth, built from the base64 of `clientId:clientSecret`:

```bash
curl -X POST "https://zoom.us/oauth/token" \
  -H "Authorization: Basic $(echo -n '{clientId}:{clientSecret}' | base64)" \
  -H "Content-Type: application/x-www-form-urlencoded" \
  -d "grant_type=authorization_code&code={authCode}&redirect_uri={redirectUri}"
```

The response includes both an `access_token` and a `refresh_token`.